**Who covers the work when a teammate has no Claude account?**

When someone who has never set up a Claude account wants help in a team channel, they can still mention `@Claude` and make a request. The work is covered by the organization. That is the default behavior of Claude Tag in channels, where holding a Claude account is not a condition for tagging Claude.